**Q: I keep hearing about Claude Skills. Are the cookbook examples only about making spreadsheets and slides, or can I learn to build my own?**

Both are covered. Alex Notov published three Skills recipes in the Claude Cookbook (platform.claude.com/cookbook) in October 2025:

- "Introduction to Claude Skills" uses Claude's Excel, PowerPoint, and PDF skills to create documents, analyze data, and automate workflows.
- "Claude Skills for financial applications" applies the same Excel, PowerPoint, and PDF skills to financial dashboards and portfolio analytics.
- "Building custom Skills for Claude" shows how to create, deploy, and manage custom skills that extend Claude with specialized organizational workflows.

The third recipe is the one for building your own, while the first two work with Claude's existing document skills.